**When a new effort level steers Claude Fable 5.1 less reliably**

Earlier replies in a conversation exert a pull on Claude Fable 5.1. They were produced under the old effort level, and the model leans toward matching them, so swapping the top-level effort value between requests gives less dependable control. The better-steering option on this model is a `system` message that carries the level in `output_config.effort`, which the Claude API offers in beta as per-message effort.